**Amazon Bedrock and the top-level `cache_control` field**

Amazon Bedrock (`bedrock-runtime`) differs from other platforms in how it treats automatic caching, the prompt caching mode that is enabled by a top-level `cache_control` field in the request. On models without automatic caching there, Bedrock returns a 400 error for that field. The app then has to place the cache marker on the newest message itself, on every turn. With InvokeModel, add `cache_control` to the end of the newest message. With Converse, add a `cachePoint` after the end of the newest message.